**If I get `tag_key_archived`, should I clean up the value I'm sending, like I would for a validation error?**

No, that code concerns the key. In the Claude Admin API for project tags (beta), `tag_key_archived` is a `400` error meaning that the tag key itself is archived.

The code for a bad value is `invalid_tag_value`, also a `400`. It means that a value breaks one of the rules for values, and the fix is to send a value that follows them.

Since the status is identical, tell them apart by reading `error.details.error_code`. Neither error names the tag responsible. Sending the tags one at a time reveals it, although every accepted request takes effect and can leave the project with only some of the tags.